**Which beta flag turns on Claude API message threads?**

*Adding `thread` to my Messages request. What header goes with it?*

Send the beta header `message-threads-2026-08-12`. Message threads are a beta feature of the Claude Messages API, and that header is required to use them. A thread holds your conversation on the server for a short time, so later turns upload only the new messages. The header is one half of the change and the `thread` parameter in the request body is the other. On the first request, which carries the full conversation, `system` and `tools`, you add this field:

```json
"thread": {"type": "create"}
```

Continue requests use `thread` as well, so include `message-threads-2026-08-12` on those too.